**The server log and how to print it**

The server log of self-hosted Claude Managed Agents covers what happens after the database schema change, which has its own record, the migration log, and runs before servers start. On Kubernetes, this prints the end of each server's log:

```bash
kubectl -n cma-server logs -l anthropic.com/role=server --prefix --tail=20
```

Swap in `--tail=-1` to search the entire log. On Docker Compose, a single command run in the Compose directory, where `docker-compose.yml` is, prints the migration log and the server log together:

```bash
docker compose logs migrate cma-server
```